**Six shortcuts that don't work when adopting Claude user profiles**

A user profile gives each end customer a `uprof_` ID, normally sent in the `anthropic-user-profile-id` header, so that Anthropic can attribute Claude API requests to that customer. The shortcuts below look like time savers during adoption.

**Creating profiles for the whole customer list in one unannounced run.** The total isn't the obstacle, since an organization can hold any number of profiles. The creation rate is limited, and going past it returns `429` with a `retry-after` header. Contact your Anthropic account team beforehand; they can raise the limit for a bulk registration.

**Packing all customers into one Message Batch.** The header sent with a batch applies to each request in it, so every request would be attributed to the same profile. Submit a separate batch for each end customer.

**Adding `user_profile_id` to an OpenAI-style request body.** On `/v1/chat/completions` the API ignores that body field. Only the header works there.

**Reusing the header code on every surface.** Amazon Bedrock takes the ID in the request body instead, and Claude Managed Agents sessions ignore user profile IDs.

**Sending a dummy ID, or none, until the real one is ready.** The two cases fail differently. The Claude API answers a malformed or unrecognized ID with a `400`. A request with no ID is accepted and simply isn't attributed to any end customer.

**Toggling the ID on and off within a conversation.** For a company that buys API access from you, the profile's `access_type` is `passthrough`. Moving to or from a `passthrough` ID mid-conversation can drop the conversation's earlier thinking blocks, so keep the same ID on each of its requests.